If the line `AnthropicClient client = new();` does not resolve in a C# project meant to call the Claude API, two things are worth checking. The project needs a reference to Anthropic's official SDK, and the file needs the directive that imports the client's namespace. One word covers both: the directive is `using Anthropic;`, and the package is named `Anthropic`.

```bash
dotnet add package Anthropic
```